`enforcement` in a response from the Claude Admin API's IP allowlist endpoints (beta) reports the allowlist's state. With the allowlist on, its `type` is `enabled` and it includes `admin_access`:

```json
"enforcement": {
  "type": "enabled",
  "admin_access": { "type": "any_address" }
}
```

With the allowlist off, the value is `{ "type": "disabled" }`. Check `admin_access` before the first write to confirm that a way back in exists if that write goes wrong.